**Q: I've done a few Zoom Phone integrations, and my recollection is that changing opt statuses on an SMS campaign's numbers uses an `update` scope, with a matching `read` scope for viewing them. Am I remembering that correctly?**

You are. In the Zoom plugin's granular scopes reference (`skills/oauth/references/granular-scopes.md` in anthropics/knowledge-work-plugins), the endpoint "Update opt statuses of phone numbers assigned to SMS campaign" uses `phone:update:sms_campaign_number_opt_status:admin` or `phone:update:sms_campaign_number_opt_status:master`.

Its read counterpart, "List opt statuses of phone numbers assigned to SMS campaign", uses `phone:read:sms_campaign_number_opt_status:admin` or `phone:read:sms_campaign_number_opt_status:master`. The two OAuth scopes name the same resource, `sms_campaign_number_opt_status`, and differ only in the action segment.